**Q: We deploy Claude Code policy both on claude.ai and through MDM. I figured they get merged, so I put the plugin keys only in the server-managed settings. Is that fine?**

That leaves a gap. By default, Claude Code reads most keys from a single managed settings source, which it selects by rank: server-managed settings come first, MDM policies second, and the `managed-settings.json` file third. Don't count on the sources combining.

A session can also run without your server-managed settings. If your plugin keys exist only there, such a session won't get them from that source. Set the plugin keys, such as `extraKnownMarketplaces` and `enabledPlugins`, in every source you deploy. In your case that means adding them to the MDM policy as well.